An evening student who works days as a paralegal keeps his case notes in a particular layout and at a particular length. He wonders whether he has to explain those preferences every time he sits down with a new opinion.

With the case-brief skill in the law-student plugin of anthropics/claude-for-legal, the first step is to load a configuration file:

```
~/.claude/plugins/config/claude-for-legal/law-student/CLAUDE.md
```

That file supplies his outline and brief preferences, meaning format and depth, along with his learning style. The skill then applies its workflow and works in his format. Learning style affects the opening move: in drill-me mode, the skill asks him to state the holding first. If the file holds no format preference, the skill falls back to its default template.